**Q: Our teams spin up workspaces all the time. Must an admin fix the human review setting by hand on each new one?**

No, a workspace policy handles that. Set one on your organization's Data retention page (platform.claude.com/data-controls/retention), and it enforces your Anthropic Human Review settings across new workspaces on Claude Platform.

Anthropic Human Review is the process in which a small team at Anthropic can review what automated safety monitoring finds, and new workspaces on Anthropic-managed storage have it on by default. The policy is aimed at new workspaces. To configure a particular workspace, an Organization Admin uses the same Data retention page, and that change can take up to 2 hours to apply.